An escape-room company turned off background file syncing on its worker to cut requests. Now the hint-writing agent keeps looking for puzzle solutions in a folder that isn't there, though sessions start normally.

On a self-hosted Claude Managed Agents (beta) `EnvironmentWorker`, the sync interval option doubles as an off switch for memory stores, the Anthropic-held files mounted under `/mnt/memory/`. Setting `memory_sync_interval` to `None` in Python, `memorySyncIntervalMs` to `null` in TypeScript, or `MemorySyncInterval` to a negative duration in Go disables memory support entirely. A session with stores attached still runs, and its system prompt still describes them, but nothing is downloaded or synced.

Disabling suits only workers whose sessions never attach a store. This company's sessions do attach one, so the fix is to remove the disabling value and return to the 15 s default, or to set a real interval of at least 5 s.